**Contributing to MCP protocol changes without owning them**

For standards-track changes to the Model Context Protocol (MCP), Working Groups hold a delegated technical decision-making and delivery role. Finance-sector problem statements, use cases, implementation experience and draft proposals can feed into SEPs (proposals for such changes) through collaboration with those Working Groups, and exploratory solutions or extensions may inform their work. The group supplying that input is the MCP Financial Services Interest Group (FSIG), for which sponsoring an SEP on its own, or standing in for a Working Group, is out of scope.